Workspace binding on an `org:admin` OAuth token does not confine it to that workspace when it calls Anthropic's Admin API endpoints. It matters in one place, though. A token bound to any workspace other than the Default Workspace cannot use the organization webhooks endpoints at `/v1/organizations/webhooks`. Those endpoints accept an Admin API key, a token bound to the Default Workspace, or a token bound to no workspace.